A recipe-site content agent crashes whenever Claude Fable 5.1 asks for two files at once and one is missing. In a Claude API tool loop, every `tool_use` block (a tool request in the response) gets a `tool_result` block matched by id, and a failure is reported as a result too. In Python, with `FILES` mapping paths to contents:

```python
tool_results = []
for block in response.content:
    if block.type == "tool_use":
        path = block.input.get("path")
        if path in FILES:
            tool_results.append({"type": "tool_result",
                                 "tool_use_id": block.id,
                                 "content": FILES[path]})
        else:
            tool_results.append({"type": "tool_result",
                                 "tool_use_id": block.id,
                                 "content": f"File not found: {path}",
                                 "is_error": True})
messages.append({"role": "user", "content": tool_results})
```

The failed call puts its error text in `content` and sets `"is_error": True`. All of the turn's results, successful or failed, travel in one user message, so the loop continues past the missing file.